Review levels were added to Code Review in the Claude Code 2.1.304 release of October 19, 2026. There are three of them: Quick, Standard and Deep, with Standard as the default. Owners choose the level for the organization, and they can also give individual repositories a level of their own that differs from the organization's choice.